A customer's need for EU data residency under GDPR led to a dedicated control plane in Frankfurt, completed in less than three weeks. That control plane ran the EU-hosted Claude models available through Amazon Bedrock. The company that built it was Vega, the North American cybersecurity startup behind an agentic cyber defense platform for enterprises.